**Briefing: the network fence in srt on Windows (alpha)**

*What is installed.* Anthropic Sandbox Runtime (srt) isolates the network on Windows with Windows Filtering Platform (WFP) filters. They are installed machine-wide at each of `FWPM_LAYER_ALE_AUTH_CONNECT_V4/V6`, and there are two, optionally three:

1. A PERMIT for loopback destinations inside the configured proxy port range, `60080–60089` by default.
2. An optional PERMIT for loopback destinations on every port but one, which is absent unless srt was installed with `--allow-loopback`.
3. A BLOCK for any connect whose token is `srt-sandbox`, the account that sandboxed commands run as. An AppContainer process started under that account is included.

*Who is affected.* The BLOCK is keyed on the sandbox account alone, so no other process on the machine is restricted.

*How traffic leaves.* A connection that the sandboxed process makes itself gets to the internet only through the JS HTTP/SOCKS5 proxies listening in the permitted range. If the process strips its proxy environment and connects directly, the kernel blocks it.

*Processes started out-of-band.* The srt README says that the separate account structurally closes surrogate-spawn escapes through Task Scheduler, BITS, `PROC_THREAD_ATTRIBUTE_PARENT_PROCESS` onto a broker-owned process, or out-of-process COM with `RunAs="Interactive User"`. The spawned process still carries the `srt-sandbox` SID (security identifier), so its own connections stay fenced and it has no rights on the calling user's files.

*Limits.* The fence blocks the identities it can name and lets everything else through. The filtering engine attributes a connect to the token in effect when its socket was created, so a sandboxed thread that puts another token on itself before creating a socket is not recognised as `srt-sandbox`. Two gaps remain for tokens that a sandboxed process can put on a thread. Traffic that a system service carries on the process's behalf is not matched either.